Offering Enterprise Frontier Safeguards to customers is the first case to check when working out what attaching a customer-managed encryption key (CMEK) does to Access Transparency, the audit record of Anthropic personnel access. The case concerns the organization that carries those customers' traffic. Attaching a key does not enable the feature across that whole organization; it turns on one workspace at a time. Because the first fitting case decides, the platform-based cases don't apply here.